**Entra is asking for an Entity ID and a Reply URL for Claude. Should I open a support ticket to get those?**

There's no need, because Support doesn't hand these out. The Entity ID, the Reply URL (also called the ACS URL), and the SCIM credentials are all shown in the WorkOS setup flow inside Claude's Identity and access settings. Where you find it depends on your organization:

- Team and Enterprise plans: claude.ai/admin-settings/identity
- Console organizations: platform.claude.com/settings/identity

Start the SSO setup flow on that page and leave it open next to the Entra Admin Center, so you can copy values into Microsoft Entra ID as you go.